Sofia manages a retail chain's Windows PCs with Intune. She imported Claude Desktop's policy definitions earlier, and now she needs a setting that only the newer definitions list. Her existing profiles still work, but using the new setting means replacing the earlier ADMX template, the Group Policy format file set that lists Claude Desktop's settings.

In Intune the replacement follows this order, as in Microsoft's "Replace existing ADMX files" procedure:

1. Note the values and assignments in the profiles that use the earlier import.
2. Delete those profiles.
3. Delete that import.
4. Import the new files.
5. Create the profiles again.

There is a gap to plan for: until the new profiles reach a device, Intune doesn't enforce her Claude settings on it.